Weather hobbyists upload station readings to a small community site, and its maintainer wants an agent to turn them into charts. The agent has to pull plotting libraries from PyPI and reach one MCP server the maintainer has configured, and nothing else on the internet.

Claude Managed Agents handles this with a cloud environment, a reusable configuration template for the containers Anthropic runs. In the TypeScript SDK:

```ts
const env = await client.beta.environments.create({
  name: "my_env",
  config: {
    type: "cloud",
    networking: { type: "limited", allow_package_managers: true, allow_mcp_servers: true },
  },
});
```

The `networking` block is nested inside `config`, next to `type: "cloud"`. The `limited` policy denies traffic by default. `allow_package_managers: true` opens PyPI, npm and similar registries, and `allow_mcp_servers: true` opens the agent's configured MCP endpoints. Both flags default to `false`. Each new session then refers to this environment by its `environment_id`.